Ending a React Native Zoom Video SDK integration takes two actions in order: the app leaves the session, and then it cleans up SDK resources. The Zoom plugin for Claude describes this in its video-sdk skill as the sixth and final step of the recommended lifecycle workflow, "Leave session and cleanup SDK resources." In the skill's call sequence, the leaving is done by `leaveSession`, with cleanup as the last entry:

```text
  -> leaveSession
  -> cleanup
```